To inspect a user's existing designs, components, variables and documentation, Claude needs direct access to the canvas that holds them. The same access lets it build new screens and flows and change a design where it sits. For the Wonder design canvas, the link that provides this direct connection is called Wonder MCP, as described in the Wonder plugin's listing in the Claude marketplace.